A museum ticket-kiosk vendor gave its Claude Sonnet 5.5 coding agent a way to ask a stronger model for guidance. After a week, the logs show no such requests, and the developer is about to paste in a more insistent prompt.

The arrangement is the advisor tool on Claude Platform, through which the working model consults a second model. Anthropic ran a consult check on September 24, 2026, with one attempt on each of 20 SWE-bench Pro problems and Claude Opus 5.5 as advisor. At `high`, its default effort level, Claude Sonnet 5.5 consulted the advisor on none of the 20. Adding the system prompt that the advisor tool documentation suggests for coding tasks left the count at zero.

Empty logs at `high` match that result. The check was small, so the developer should count consults on the kiosk tasks before relying on the pairing.